`docker compose down` stops a Docker Compose install of an old MCP tunnel marked "This is a beta tunnel" in Claude Enterprise. Run it in the old install's directory, once for each install of the old tunnel:

```bash
docker compose down
```

A second action follows the command: take that install's renewal job out of the host's schedule.